At a marketing agency, Farid wrote a Model Context Protocol (MCP) server around a cloud analytics API and has been walking from desk to desk installing it for account managers. The API uses OAuth sign-in, which has been awkward to get working on all those machines.

For a server that wraps a cloud API, the `build-mcp-server` skill in the `mcp-server-dev` plugin defaults to remote Streamable HTTP. The reasons match Farid's complaints. Users face zero install friction, and a single deployment serves everyone. OAuth flows also work properly, because the remote server can handle redirects and token storage. With the skills installed in his coding agent, Farid can ask for help building the server and state that it wraps a cloud API with OAuth 2.0, is meant for his team, and returns plain text results.